Every Monday, Luis updates a spreadsheet of the agents that his product team runs on the Claude API, asking around to learn which were added, changed or retired. The sheet is usually out of date by Wednesday.

The Claude API's webhooks, a beta feature, define four event types for agents: `agent.created`, `agent.updated`, `agent.archived` and `agent.deleted`. The name appears in the payload's `data.type`, and each event carries `agent_id`, the ID of the agent that triggered it, together with `organization_id` and `workspace_id`. Luis can have his handler update the matching row whenever one arrives. In plain Python:

```python
AGENT_EVENTS = {"agent.created", "agent.updated",
                "agent.archived", "agent.deleted"}

data = payload["data"]
if data["type"] in AGENT_EVENTS:
    print(data["agent_id"], data["type"])
```

Archiving and deleting are separate event types, so his sheet can track both. He uses `agent_id` because the `id` inside `data` is deprecated.